**Is claude.ai the only place to change how Claude works in Slack?**

*Q: Last I heard, you had to open each channel in the admin UI. Has that changed, and is the alternative generally available?*

There's an API for it, though it's a beta. The Claude Tag API changes Claude Tag settings, such as whether Claude is on in Slack, its instructions and its model, with no need to edit each channel in claude.ai. That lets you fit Claude to each team from code.

Before planning around it, check three things:

- Only Claude Enterprise organizations can use it.
- Its beta header is `experimental-claude-tag-2026-10-21`.
- The sample requests expect an Enterprise Admin API key in the `ANTHROPIC_API_KEY` environment variable.